Oluwaseun handles vendor accounts at a software company that already pays Anthropic for Claude. A product team is adopting Gumloop, an AI agent platform on the Claude Marketplace, and plans to run its agents on Claude. He asks whether that usage can be charged by Anthropic, the vendor he already deals with.

Gumloop supports linked billing, which is in beta. It comes with one condition: Anthropic must bill the customer's Claude Platform organization directly. Oluwaseun checks this first. If the condition holds, the company can link its Claude Platform organization in Gumloop. Once the link is made, Anthropic bills the company for the Claude usage that takes place in Gumloop. The linking step happens in Gumloop, and the bill for the Claude usage comes from Anthropic.